Issues keep arriving on an open-source note-taking plugin, all asking a version of the same thing: "Does the summarize button work with my cloud account?" The maintainer wants a compatibility list in the readme and needs to know where the underlying interface can be relied on.

The plugin uses the Messages API, Anthropic's direct way of prompting Claude, which is stable on seven platforms:

- Claude API
- Claude Platform on AWS
- Amazon Bedrock
- Amazon Bedrock (bedrock-runtime)
- Microsoft Foundry
- Claude Models on Google Cloud (Anthropic managed)
- Claude Models on Google Cloud (Google managed)

Users on AWS therefore have three entries, users on Google Cloud have two, and Microsoft users have Microsoft Foundry. The maintainer adds one caution beneath the list: partner-operated platforms set their own model retirement schedules, so a user should check a model's status on the platform in use.